To keep things tidy, the developer of a pet supply store's support bot on the Claude API placed everything in the system prompt: persona, product details, return rules and sample conversations. The reasoning was that instructions should stay apart from what shoppers type.

That arrangement is tempting, but Claude works best with the bulk of its prompt content written inside the first `User` turn, the opening user message of the conversation. Role prompting, which means telling Claude who it is and what its job is, is the only exception and belongs in the system prompt. For the pet store, the fix is a split. The system prompt keeps a short statement that Claude is the store's friendly support assistant. Product details, return rules and sample conversations move into the first `User` turn.